Altering Claude's tools partway through a conversation can be done by value or by reference. By value calls for beta `inline-tools-2026-09-15`, which also handles references and is offered on Microsoft Foundry, Claude Models on Google Cloud (Anthropic managed), Claude Platform on AWS and the Claude API. Reference-only changes use beta `mid-conversation-tool-changes-2026-07-01`. The feature, mid-conversation tool changes, is also in beta on Vertex AI and Amazon Bedrock, with InvokeModel excluded per the docs. It shares its models with mid-conversation system messages: Claude Haiku 5.5, Sonnet 5.5/5.6, Opus 4.8/5/5.5/5.6, Fable 5/5.1/5.2 and Mythos 5/5.1/5.2. Claude Sonnet 5 is left out.